The two domain filters of Claude's web fetch tool are named `allowed_domains` and `blocked_domains`. The first lists the only domains that web fetch may retrieve from, and the second lists domains that it must never retrieve from. A tool definition uses one or the other, because the two cannot be combined. In the Messages API they go on the tool entry in `tools`. On Claude Managed Agents they go on the `web_fetch` entry of the agent toolset.

```json
{
  "type": "web_fetch_20250910",
  "name": "web_fetch",
  "allowed_domains": ["example.com", "docs.example.com"]
}
```